A department administrator needed a former research assistant to stop using the Claude account the university had provided. Her plan was to email him and ask him politely not to log in again. Claude for Education has a direct way to handle this: the Primary Owner can remove a user's access to the Claude for Education account if necessary. The Primary Owner is the person the university's organization has designated to manage Claude for Education accounts and all associated data. Instead of relying on an informal request, the department administrator should bring the case to the Primary Owner, who is able to take away the access. The same fact applies from the user's side: anyone holding a Claude for Education account can have that access removed by their university's Primary Owner.